`Betas = ["<beta-flag>"]` is the line that the Anthropic C# SDK's beta request skeleton adds to the usual `Model`, `MaxTokens` and `Messages` fields. `<beta-flag>` is a placeholder for the flag of the Claude API beta feature in use. The skeleton has one further difference inside the request: its user turn is a `BetaUserMessageParam`, where a non-beta request has a `UserMessageParam`. The request goes to `client.Beta.Messages.Create` with types from `Anthropic.Models.Beta.Messages`.

```csharp
var response = await client.Beta.Messages.Create(new MessageCreateParams
{
    Model = "claude-opus-5-6",
    MaxTokens = 4096,
    Betas = ["<beta-flag>"],
    Messages = [ new BetaUserMessageParam { Content = "Summarize this changelog." } ],
});
```